# Adaptive thinking and effort across Claude models

Claude models have offered two ways of handling thinking. *Extended thinking* is the manual mode found on earlier models, in which the developer sets `budget_tokens`. *Adaptive thinking* hands the decision to the model, which works out how much to think, and the developer steers it through the *effort* parameter.

Claude Opus 5.5, now a legacy model, uses the adaptive form and keeps it on at all times. There is no way to turn it off. A developer who wants shallower or deeper thinking changes effort, whose default on the Claude API is `medium` for this model.

Its successor, Claude Opus 5.6, has the same arrangement: always-on adaptive thinking and a `medium` default. The two also agree on a 1M-token context window, 128K tokens of synchronous output, and $4 input / $20 output per million tokens. Claude Opus 5.6 has the later reliable knowledge cutoff, October 2026 against June 2026.

The other current models all offer 1M tokens of context and 128K tokens of max output, but they vary elsewhere:

| Model | Thinking | Default effort | Input / output per MTok | Knowledge cutoff |
| :-- | :-- | :-- | :-- | :-- |
| Claude Fable 5.2 | Adaptive (always on) | `high` | $8 / $40 | Jun 2026 |
| Claude Sonnet 5.6 | Adaptive (always on) | `medium` | $2 / $10 | Oct 2026 |
| Claude Haiku 5.5 | Adaptive | `medium` | From $0.10 / $0.50 | Jun 2026 |

Two entries stand apart. Claude Fable 5.2 is the only current model that defaults to `high`, so a request moved there from Claude Opus 5.5 without an explicit effort value gets a different setting. Claude Haiku 5.5 is described as adaptive without the "always on" qualifier.